`attributionProject`, once set, is confirmed the next time an interactive Claude Code session starts. A startup line names the claude.ai Project used for usage reports and the file that supplied it:

```text
This session names claude.ai Project 4b1d7e2a-9c3f-4e8a-b6d1-2f5a7c9e0b13 for usage reports (~/.claude/settings.json)
```

When the line shows a UUID, check that it matches the address of a Project you can open. Runs with `claude -p` or through an SDK never print this line.